**`$N` after capitals in Claude Code skills and commands**

`$N`, a dollar sign followed by a number, was given an exception in Claude Code 2.1.347, released December 14, 2026. In skills and commands, when it comes after one or two capital letters, it stays exactly as written. Use the `$ARGUMENTS` form in that position instead.

```
ID$1            stays as written
$ARGUMENTS[1]   use this instead
```